Writing an internal handbook for the IT staff at a furniture retailer, Olu wants to give fellow administrators a direct link instead of a long description of where to click. The entry he is drafting explains how to control whether staff can rate things with thumbs up or thumbs down in Claude Console.

The page he needs is called Data retention, and its address in Claude Console is platform.claude.com/settings/privacy. The address ends in "privacy" while the page's name is Data retention, so Olu lists both in the handbook.

His entry continues with what an Admin does after following the link: find Usage data and feedback, then toggle the feedback switch on or off. That switch manages whether members of the Console organization can submit thumbs up / thumbs down feedback to Anthropic.